**`--environment-secret-file` and `GET /healthz` on the self-hosted runner**

`--environment-secret-file` became the source for secret rotation without a restart on Claude Code's self-hosted runner in version 2.1.347 (December 14, 2026): the orchestrator picks up a new secret from that file. The release also added `connected` and `last_error` to `GET /healthz`, which show why a runner isn't polling, plus a log warning and two `/metrics` gauges for low memory on Linux.

```
--environment-secret-file
GET /healthz
```